### `.AsAny()` is missing on my union

**Question.** I thought every response union in the Anthropic Go SDK had `.AsAny()`. What's the alternative, and when would I pick each?

**Answer.** `.AsAny()` isn't guaranteed on every union. A response union is a flattened struct covering several variants, and there are two ways to convert it. One is a variant-specific method following the pattern `.AsFooVariant()`, where `Foo` is a placeholder. The other is `.AsAny()`, if the union has it, which fits a type switch over several variants:

```go
// animal is an illustrative AnimalUnion
switch variant := animal.AsAny().(type) {
case Dog:
	fmt.Printf("dog: %+v\n", variant)
case Cat:
	fmt.Printf("cat: %+v\n", variant)
default:
	panic("unexpected type")
}
```

Message content blocks offer it, as in `block.AsAny().(anthropic.TextBlock)`. Where it's absent, use the variant method.